**Comparing the five tool groups of the Make plugin for Claude**

The Make plugin in the Claude marketplace lists 24 tools. Sorted by the kind of Make object in each name, they fall into five groups of uneven size.

| Make object | Tools | Actions in the tool names |
|---|---|---|
| Scenarios | 10 | list, get, create, update, delete, activate, deactivate, run, interface, set_interface |
| Data stores | 5 | list, get, create, update, delete |
| Data store records | 5 | list, create, update, replace, delete |
| Connections | 2 | list, get |
| Teams | 2 | list, get |

Scenarios have the largest group. `scenarios_list`, `scenarios_get`, `scenarios_create`, `scenarios_update` and `scenarios_delete` follow the same five actions as the data store tools. The other five have no counterpart in any other group: `scenarios_activate`, `scenarios_deactivate`, `scenarios_run`, `scenarios_interface` and `scenarios_set_interface`.

Data stores and the records inside them are handled separately, with five tools each, and the two sets differ in one action. The store tools include a get action, `data-stores_get`, next to `data-stores_list`, `data-stores_create`, `data-stores_update` and `data-stores_delete`. The record tools have a replace action in its place, `data-store-records_replace`, listed with `data-store-records_list`, `data-store-records_create`, `data-store-records_update` and `data-store-records_delete`.

Connections and teams form the two smallest groups. Their only tools are `connections_list`, `connections_get`, `teams_list` and `teams_get`, so the plugin lists nothing for creating, updating or deleting either kind of object.

Spelling also differs between groups: the two data prefixes, `data-stores` and `data-store-records`, contain hyphens, and an underscore separates each prefix from its action.